**Q: I assumed I have to install our `otlpHeadersHelper` on every SSH server, since Claude Code runs there in a Claude Desktop remote session. Right?**

No. Claude Code does run on the host in a Claude Desktop SSH remote session, but the `otlpHeadersHelper`, which supplies headers for OpenTelemetry export, runs on the user's device. It runs at session start, and the remote session keeps those headers for its whole lifetime. The helper belongs on the device with Claude Desktop rather than on the servers, and a long-running remote session goes on using the headers that it received when it began.